**Why is our Claude Team invoice higher than the "Projected total" in settings?**

*I budgeted from the number on the billing page, assuming it was the final amount, and the invoice came in above it.*

The Projected total in Organization settings > Billing leaves out tax, so it will be lower than the total on your invoice. Treat it as a pre-tax figure when you budget.

On a Claude Team plan purchased directly on the web, the tax on an invoice is calculated from your organization's billing address. Compare the invoice's tax amount with the gap you noticed between the Projected total and the invoice total.